**Contents of the self-hosted Agent Proxy check**

The check is the request description that a Claude Tag self-hosted Agent Proxy (public beta, run in your own network) sends to Anthropic before forwarding a session's HTTP or HTTPS request. It includes the method, scheme, host, port, path, and content length. It also carries a random request ID, the features the proxy supports, and a credential for the session. By default the check holds the whole query string and each header the proxy doesn't remove, value included. Cookies are among those, and so are API keys placed in headers other than `Authorization`.